Fatima is building an internal dashboard for a retail chain's help desk. Agents want one row per answered Claude access request, showing which request it was, what kind, and how it turned out.

The Compliance API supplies those columns through the `admin_request_resolved` activity returned by `GET /v1/compliance/activities`. It records that a member's request for admin action was approved or dismissed, and it carries these fields:

- `admin_request_id`: the tagged ID of the request that was answered, in the form `adrq_...`
- `request_type`: the kind of request, for example `"role_upgrade"`
- `decision`: `"approved"`, `"dismissed"` or `"unspecified"`

A trimmed record could look like this:

```json
{
  "type": "admin_request_resolved",
  "admin_request_id": "adrq_...",
  "decision": "approved",
  "request_type": "role_upgrade"
}
```

Fatima gives her outcome column three states rather than a yes/no flag, because `"unspecified"` is also a possible value.